Which devices are enrolled, which users are affected, what incidents and issues exist, and what the security posture looks like are questions that can span a whole portfolio of clients. Reviewing posture, exploring devices and users, and searching and investigating incidents and issues can all be done from within Claude on Guardz security data. The marketplace plugin that offers these capabilities is called Guardz.